A freelance engineer named Tomasz has agreed to link two systems for a logistics client. He wants to know how much of the job Claude can help with, from an empty folder to something running live, or whether the help stops at writing code.

Versori's listing for its Versori Skills plugin in the Claude marketplace names five things that Claude can do with it when building data integrations:

1. Bootstrap projects, meaning set up their starting structure.
2. Configure systems and connections.
3. Generate type-safe TypeScript workflows.
4. Run local validation via Deno, a runtime that executes TypeScript.
5. Deploy to production.

By Versori's account, then, the plugin reaches past code generation into setup, local checking and deployment. For Tomasz, the details that matter are the language and tools: workflows are TypeScript, validation runs locally through Deno, and the work uses the Versori platform and versori-run SDK.